**Expired, malformed or under-scoped tokens on Zoom MCP**

An OAuth token sent to the Zoom MCP server can fail because it is past its expiry, badly formed, or missing scopes that are required. The Zoom plugin's `zoom-mcp` skill (Anthropic's knowledge-work-plugins repository) prescribes one response for all three cases: refresh the OAuth token, and check that the MCP-specific scopes are in place. The error that signals these conditions is `-32001 Invalid access token`.